Keeping Claude out of a person's other chats and tasks, so that it can't search, list, or read them, came down to one entry in third-party (3P) deployments as of Claude Desktop v20.3155.1 (2026-12-24). The block doesn't stop the main chat of a project from reading that project's threads. Other `mcp__session_info` entries should stay in place until every device has updated. The entry to add to `disabledBuiltinTools` is `mcp__session_info__conversation_search`.